A patent litigator receives an infringement spreadsheet an hour before a team call and needs to see at a glance which parts of the claim still lack proof. If it came from the /claim-chart skill in the litigation-legal plugin (Anthropic's claude-for-legal repository), the cell colors report each element's state. In patent mode they are:

- White: `mapped`
- Yellow: `construction-dependent`, `partial` or DOE
- Orange: `needs-evidence`
- Red: `not-found`

The orange rows also appear on the `_gaps` sheet, which lists `needs-evidence` rows with what is still needed. For yellow `construction-dependent` cells, the patent-only `_constructions` sheet records the disputed terms and the constructions assumed. This state-based color scheme follows the pattern of the corporate-legal plugin's `tabular-review` skill, and it applies whether the team uses Excel or Sheets.